A donation widget on a charity's website sometimes ignores clicks. The maintainer's Claude agent can see the unresponsive button in screenshots, and the maintainer pastes script errors into the chat by hand.

The browser use tool on the Claude API has an optional member tool for this, `read_console`, which returns a tab's log, warning and error lines. Optional members are disabled by default and are switched on in `configs`:

```json
{
  "type": "browser_toolset_20260801",
  "configs": { "read_console": { "enabled": true } }
}
```

Two conditions should hold first: the executor (the application code that runs Claude's browser calls) implements the member, and the task needs it. Here both do, provided the automation captures console output. The same shape, `"configs": {"file_upload": {"enabled": true}}`, would enable uploads, which this task doesn't need, so that member stays off. Console entries are page-controlled, so credential-like values should be redacted before they are returned.